The research summary template in Anthropic's clinical-trial-protocol-skill (anthropics/life-sciences repository) has seven sections, in this order: Intervention Overview, Similar Clinical Trials, FDA Regulatory Pathway, FDA Guidance Documents, Study Design Recommendations, Key Insights and Recommendations, and Next Steps. Intervention Overview records the type (device or drug), the indication, a description and the mechanism of action. Similar Clinical Trials lists the top 5-10 similar trials, each with its NCT ID, title, phase, status and key findings.